The instruction "state this to every agent word for word" belongs in a Claude Managed Agents (beta) agent's `system` prompt when a rule must reach all agents in a dynamic workflow. The agent writes the workflow, including the prompts for the agents it defines, so the instruction tells it to carry the rule over unchanged. Verify the result by searching the workflow for the rule's words.